`retrieve()` on `client.beta.organization.ip_allowlist` in the Anthropic Python SDK reads an organization's IP allowlist through the Claude Admin API (beta):

```python
client = anthropic.Anthropic()

allowlist = client.beta.organization.ip_allowlist.retrieve()

print(f"ranges: {', '.join(allowlist.ip_ranges)}")
print(f"version: {allowlist.ip_ranges_version}")
```

`ip_ranges` holds the ranges, and `ip_ranges_version` identifies this list. A caller that plans to write keeps the version, since `update()` requires both `ip_ranges` and `ip_ranges_version`.